Code that makes the model call a tool in order to receive schema-valid JSON needs rework for Claude Fable 5.2. Two routes remain: JSON outputs, or `strict: true` (strict tool use) alongside `tool_choice: {"type": "auto"}`. Neither route is open for this model when the organization uses customer-managed encryption keys. The pattern being replaced looks like this and returns a 400 `invalid_request_error`:

```json
{"tool_choice": {"type": "any"}}
```

Naming one tool with `{"type": "tool", "name": "..."}` fails identically. Both are forced tool use, which Claude Fable 5.2 doesn't support.